**Two defaults and their overrides when registering a tool class (Anthropic Java SDK)**

Handing a class to the beta `MessageCreateParams` builder's `addTool()` triggers two automatic decisions. The SDK picks a tool name, and it checks the JSON schema derived from the class. Each decision can be overridden for one tool, in a different place.

*The name.* The class's simple name is rewritten in lowercase, and the neighbors of each capital determine whether an underscore is inserted before it. A capital that follows a lowercase letter gets one, which explains `GetWeather` to `get_weather` and `ParseJSON` to `parse_json`. A capital with an uppercase letter on its left and a lowercase letter on its right gets one too, which splits `MyJSONParser` into `my_json_parser`. No other position does. A digit on the left does not count, so `S3Upload` yields `s3upload`. The override sits on the class: annotate it with `@JsonTypeName`, and the SDK uses that value as written.

*The schema check.* The SDK applies its own rules locally. They are close to the subset of JSON Schema that the Claude API supports, but the two differ; `pattern` and `default` are among the things the local rules reject. The override sits at the call site, as a second argument from the `com.anthropic.core` package:

```java
import com.anthropic.core.JsonSchemaLocalValidation;
import com.anthropic.models.beta.messages.MessageCreateParams;
import com.anthropic.models.messages.Model;

MessageCreateParams.Builder createParamsBuilder = MessageCreateParams.builder()
    .model(Model.CLAUDE_OPUS_5_6)
    .maxTokens(2048)
    .addTool(GetWeather.class, JsonSchemaLocalValidation.NO)
    .addUserMessage("What's the temperature in New York?");
```

With `JsonSchemaLocalValidation.NO`, checking of the `GetWeather` schema is left to the API. Note the import: this `MessageCreateParams` is the one in `com.anthropic.models.beta.messages`, while `Model` comes from `com.anthropic.models.messages`.